# Diagnosing one silent Claude Tag thread by elimination

Suppose Claude showed a working indicator in one Slack thread, never replied, and keeps responding elsewhere. Search the thread for a notice beginning `:mute: Claude is muted in this thread` or one ending `stopped Claude's response in this thread. Mention @Claude to pick up again.` If neither is there, fixes aimed at the whole workspace won't help, because the fault lies in one place: Claude Tag's session for that thread is stuck.